Amara makes a science homework helper for iPad. Its questions span many subjects, and she can't decide which backup model should take over when a request is declined in one policy area or another.

She can leave that choice to the API. In `ClaudeForFoundationModels`, the beta Swift package for Apple's Foundation Models framework on the OS 27 betas, a fallback is a model on which the API retries a declined request. Instead of listing models, Amara passes `.serverDefault`:

```swift
ClaudeLanguageModel(name: .opus5_5, auth: auth, fallbacks: .serverDefault)
```

With `auth` as her credential, this uses the default fallback configuration of the requested model, here `claude-opus-5-5`. The API picks the fallback recommended for the policy area of the refusal. For an area with no recommended fallback, the refusal stands, so her app still needs to cope with declined requests.